Mei, a data engineer, built a helper in Claude Code for reviewing SQL migrations and labeled it "helps with database stuff." Claude seldom hands it any work. Her plan is to replace the label with three paragraphs covering every case.

The field she is editing is the subagent's `description`. Claude uses each subagent's description to decide when to delegate tasks to it, so the wording needs to be clear. It also needs to be short, because descriptions take up context. Three paragraphs would fix the first problem and create the second. One precise statement of the job and the moment to use it does both:

```markdown
description: Reviews SQL migrations for mistakes. Use after writing or modifying a migration.
```

The longer guidance belongs in the subagent's system prompt, which only loads when that subagent runs.